Is a session created with the Zoom Video SDK the same as a Zoom Meeting? It is not, according to the guidance for Flutter developers in the partner-built Zoom plugin for Claude: Video SDK sessions are custom sessions. The point appears as the first of four core notes in the skill named zoom-video-sdk-flutter, which the GitHub repository anthropics/knowledge-work-plugins hosts for apps that build custom real-time video session experiences.